A supervising partner is about to sign a brief written by a junior colleague and wants the cited cases and statutes checked before it goes out. The Clio plugin for Claude includes citation checking: it verifies the authorities cited in a document that the user supplies. The partner provides the brief and asks for its citations to be verified. The check runs on the document he hands over, so he supplies the version he intends to file. The same feature works for a brief from the other side, or for any other document whose authorities he wants confirmed. The plugin requires Clio Work, and its features and jurisdictions depend on his plan.